A completed event for an EDR (endpoint detection and response) sensor install in Claude's virtual machine sometimes has to be counted as unconfirmed. That is the case when a released build of Claude Desktop sends the event with one particular attribute set to `true` where `false` is expected, and the administrator should then look into how the app was started. The attribute, present on completed and failed events, is `test_hooks_latched`.